**Q: We're planning an integration that manages Claude's Slack plugins programmatically. Is the Claude Tag API stable, and can any account call it?**

No on both counts. The Claude Tag API is in beta, and only Claude Enterprise organizations can use it. That applies to the endpoints that read and update a Claude Tag Bundle's plugins too. (A Bundle gives Claude tools in the Slack channels and workspaces it's attached to.) The beta header is:

```
experimental-claude-tag-2026-10-21
```

In the Python SDK, the plugin calls sit under the beta namespace, at `client.beta.organization.claude_tag.bundles.plugins`. Confirm that your organization is on Claude Enterprise before you build anything against them.